**Event streams that end early**

The event stream of a Claude Managed Agents (beta) session delivers the tool call events that an async tools client acts on. It can drop, and the server can end it with no error after several minutes with no event. To prepare, the client records each call's ID before starting the call and its result before sending it. Both records belong in storage that outlives the client. When the stream ends early, the client reconnects to the session.